**Export session** is the menu option in the standalone Claude Science app that saves a chat. Open the chat's menu, choose **Export session**, then select **Download**. You get a JSON file of that one chat, so repeat the steps for every chat you want. The export doesn't include files, which have to be downloaded separately. It also needs access to the standalone app, which ended on December 16, 2026 (January 8, 2027 for Enterprise).